When a fresh ticket lands and nobody has yet sorted it into a category, rated it from P1 to P4, picked the team that will own it, or confirmed whether it repeats an existing ticket or a known issue, it is at the stage that one skill in Anthropic's customer-support plugin was written for. The duplicate and known-issue check is meant to happen before routing. The skill covering these situations is ticket-triage, from the anthropics/knowledge-work-plugins repository.